DestVI, which estimates cell type proportions per spot, requires gene overlap between reference and spatial data and a trained CondSCVI reference model. The Bio-Research plugin's scvi-tools skill (anthropics/knowledge-work-plugins) therefore cuts both datasets to shared genes and fills any missing "counts" layer from `X`. It next trains `scvi.model.CondSCVI` on the reference, creates the spatial model with `scvi.model.DestVI.from_rna_model(adata_spatial, ref_model)`, trains it and calls `get_proportions()`. This sequence is the body of `deconvolve_spatial`, which opens as follows.

```python
common_genes = adata_ref.var_names.intersection(adata_spatial.var_names)
adata_ref = adata_ref[:, common_genes].copy()
adata_spatial = adata_spatial[:, common_genes].copy()

if "counts" not in adata_ref.layers:
    adata_ref.layers["counts"] = adata_ref.X.copy()
if "counts" not in adata_spatial.layers:
    adata_spatial.layers["counts"] = adata_spatial.X.copy()
```